# Questions about Linked billing, from code exchange to first charge

These answers cover Linked billing in the Claude Platform OAuth beta, which lets a customer's Claude organization pay for Claude API requests sent by your app. The code exchange is the request in which your back end redeems the authorization code issued after the customer approves.

**The exchange returned `unauthorized_client`. Where should I look?**
Start with your app's configuration. In most cases the app has no operator service account (the identity that your back end sends requests as), has no default workspace, or has a workspace that is archived.

**Can I retry after `invalid_grant`?**
Not if the redirect URI or the PKCE verifier was wrong, because that mistake uses up the code and the customer has to approve again. The same error appears for a code that expired or was used before.

**What if the exchange never answered?**
A timeout is the case where you resend: submit the same code once more.

**Is the returned `access_token` my service account's token?**
No. It is the customer's own token and is separate from your service account's. It can bill that customer alone and works for up to 1 hour. Treat it as a secret, and do the same with the `refresh_token`, which you receive if you asked for `offline_access`.

**The exchange succeeded, but a billed request returns `user_profile_not_billable`. Why?**
The customer's organization may not be billable. One example is an organization that has no billing set up. On `/v1/messages`, this code arrives in `error.details.error_code`.